**So I can start Claude Code work from my phone or from Slack when I'm away from my dev machine, right?**

Right on both counts. Anthropic's product page lists quick access to Claude Code, its coding product, from a browser, from the mobile app, or from Claude on desktop. Anthropic presents those options as suited to parallel work or to coding on the go, which matches the situation of being away from your usual machine. Slack appears on the page as a further entry point: you can kick off coding tasks there.